**`hub.pull("hwchase17/xml-agent-convo")`**

`hub.pull("hwchase17/xml-agent-convo")` downloads a prebuilt prompt for conversational XML agents from LangChain hub. An XML agent is the LangChain agent type whose tool calls are written in XML tags. The call appears in the Claude Cookbook's Python tutorial "Claude RAG agents with LangChain v1", published March 14, 2024 for langchain 0.1.11:

```python
from langchain import hub

prompt = hub.pull("hwchase17/xml-agent-convo")
```

This prompt is one of three things required to create the XML agent. An LLM and a list of tools are the other two.